A landscaper's nephew signed the company up for HubSpot long ago, and nobody remembers which plan they are on. The landscaper just wants his posts scheduled. The social-content-engine skill in Anthropic's Small Business plugin includes a tier check for cases where Claude is unsure whether the user has HubSpot Marketing Hub Professional, the plan that social staging requires. Claude makes this call and checks the `subscriptionType` on the account:

```
GET /crm/v3/objects/companies?limit=1
```

If the API returns a 403 on social endpoints, Claude is to tell the user: "HubSpot campaign staging requires Marketing Hub Professional. Your current plan doesn't include it. I can export a scheduling CSV instead — would that work?" The CSV is a file that can be imported into Buffer, Later or another scheduler.